**If I send a Claude API request with the sampled flag off in `traceparent`, I figure my MCP server gets no trace context at all, since the API isn't tracing. Correct?**

No. With the sampled flag off, the Claude API emits no OpenTelemetry span for the request, but it still forwards the `traceparent` to your MCP server, with the flag preserved. The server finds it in `params._meta` of requests such as `tools/call`.

Because the flag is kept, your server can read it and tell whether to record spans of its own. This holds for servers connected through the Messages API's MCP connector or the Managed Agents MCP connector.